During its nightly status sweep, a help-desk automation service for hotel chains finds that one chain's approval has been pulled. The on-call developer wonders whether to leave that chain's requests where they are and wait for errors to appear.

The service offers Enterprise Frontier Safeguards (EFS) to its customers through Claude Platform, and the chain's user profile now shows `programs.efs.status` as `rejected` (`Programs.Efs.Status` in the C# and Go SDKs). The action that matches this value is to move the chain's traffic off EFS, which is one of the ways a platform ends EFS for a customer. Waiting is risky, because Anthropic can withdraw a customer's approval and then refuse that customer's requests in a workspace with EFS on.

One exception applies. If the chain gets zero data retention (ZDR) instead of EFS, the developer follows the rules for stopping ZDR in place of this step.